**Q: I administer our Claude for Government organization. Is there one switch that lets members make designs and slide decks in Claude Desktop?**

There are two, because Design and Slides are separate settings. As a tenant administrator or organization owner:

1. Go to **Settings > Config** in the admin portal.
2. Under **Product availability > Artifact types**, expand **Design** or **Slides**, turn on its switch, and click **Save changes**.
3. To turn on both, repeat step 2 for the other setting.

Both features are in beta and are off until you do this. Members need Claude Desktop 6.6395.0 or later, and they get the change when they restart the app.